# Decision guide: is Component View right for a React app that hosts Zoom meetings?

Component View is an option in the Zoom Meeting SDK for Web. The Zoom plugin for Claude, kept in the partner-built section of Anthropic's knowledge-work-plugins GitHub repository, has an example file about it called "Component View (React) Example". That file names the conditions under which Component View is the choice, and a developer can put them to a project as three questions.

**Should the meeting appear inside the app's own interface?** The example recommends Component View when the goal is an embeddable meeting experience within the developer's UI.

**Are Promise-based APIs wanted?** A Promise is the JavaScript object that stands for the eventual result of an asynchronous call. The example lists a wish for APIs built this way as a reason to use Component View.

**Does the team want more say over layout?** More layout control appears alongside Promise-based APIs among the example's reasons.

## When the answers are yes

The example is where the work begins. By its own description it is a minimal "get it to join" shape for Component View in a React app, and it expects more layout, state and event handling to be added afterward. For the full integration and event patterns, it sends the reader to `../component-view/SKILL.md`.

## When the product choice is still open

The plugin's README lists slash workflows, which are implemented as skills under `skills/`. The `/start` workflow takes a Zoom app idea and routes it to the right product and build path, and `/build-zoom-meeting-app` builds an embedded or managed Zoom meeting flow.